# Handoff note: from the developer to the Claude Enterprise administrator

Subject: our Inference hooks server is ready to be connected

I've finished the first version of our AI security server. That is the HTTPS service Anthropic calls when Inference hooks are on (the feature is limited to Claude Enterprise organizations). For each governed request Anthropic sends it a signed `POST` with the conversation transcript, and it replies with allow or deny. If we later enable file checks, file frames reach the same server in the same manner.

**The URL to enter**

`https://hooks.example.com/claude/verdict`

Please paste it whole. Anthropic adds nothing to the end of it, since the configured URL is itself the endpoint, and I picked that path freely. Don't substitute an address that forwards to this one: the URL has to be the final destination, and the server must answer without redirects.

**What I've already confirmed**

- It is served over `https://` on port 443.
- The host is publicly routable and has an IPv4 address. It also has IPv6 addresses, but Anthropic connects over IPv4 regardless.
- The certificate validates against the public CA trust store.

**What I need from you**

1. Set the URL as the endpoint and run **Test connection**. The result shows the verdict my server returned. This version allows everything, so an allow result proves the round trip.
2. Tell me whether our organization has a signing secret yet. The `webhook-*` signature headers are attached only once it does, and I need them for signature verification.

When those headers are present, I'll correlate log entries by `webhook-id`, which matches the `request_id` in the body and is an opaque identifier for one frame.

Please hold off on enforcing until signature verification is in place, because the server currently accepts unsigned requests too.